An assistant principal planning staff training asks which grades are most likely to have a struggling reader's problem labeled wrongly. The English language arts (ELA) reference of Anthropic's `k12-lesson-differentiation` skill gives a direct answer: it calls grades 3–5 "the highest-risk grade band for misidentification." Its reason is that a student who appears to have a comprehension problem may actually have a fluency gap. The reference's default profile for below-level students in these grades is adequate decoding accuracy with low automaticity, which taxes working memory and degrades comprehension. To guard against the mistake, the skill tells Claude, for K–5 lessons, to determine whether the likely barrier is decoding/fluency or comprehension/vocabulary before it selects scaffolds.